`slack_channel` is a nested block found under both `sources.instructions` and `sources.model` in the Anthropic Terraform provider's `anthropic_beta_claude_tag_slack_channel` resource, which describes a Slack channel set up for Claude Tag. The block contains `slack_channel_id`, a read-only string. Its value is the channel's identifier, and that identifier begins with the prefix `slch_`.

```text
sources.instructions.slack_channel.slack_channel_id
sources.model.slack_channel.slack_channel_id
```